**Why a company account can look different from a personal one**

Priya administers Claude for a logistics firm on the Enterprise plan. An employee reports that the settings for what Claude remembers look different at work than on his personal Pro account, and he asks whether Enterprise misses out on the newer version.

Enterprise is included. Claude's improved experience for memory from chats, called the new memory experience, is available on all plans: Free, Pro, Max, Ultra, Team and Enterprise. The exception is that a small number of Team and Enterprise organizations still use the legacy memory experience, and Priya's firm may be one of them.

She can check in Settings. Seeing **Memory** in **Settings > Capabilities**, or a **Generate memory from chat history** setting in the updated Settings layout, means the legacy experience. **Settings > Memory**, or **Memory from chats** in **Settings > Your Claude**, means the new one.